**Q: Say I'm a doctor with a patient coming in shortly. What do I actually do in Elation Health's Clinical Insights, and what comes back?**

Before the visit, you click one of the customizable buttons in Elation's electronic health record, such as "Summarize last three visits" or "search for a condition." Claude Haiku 4.5, the model that powers Clinical Insights, then synthesizes the most relevant information from the chart: recent assessments, treatment changes, lab trends, vitals and follow-ups. The result, as Anthropic's customer story on Elation Health describes it, is a concise summary with citations back to the underlying notes, labs and problem list entries, so you can check statements against the chart itself.